# Troubleshooting: a Pydantic-generated schema is rejected as a custom tool

**Applies to:** Claude Managed Agents (beta, header `managed-agents-2026-04-01`, on the Claude API and Claude Platform on AWS), when a self-hosted sandbox worker exposes a Model Context Protocol (MCP) server's tools as custom tools, which are tools your own code runs.

**Symptom.** An MCP tool's `inputSchema`, copied into a custom tool's `input_schema`, is not accepted.

**Likely cause.** Generators such as Pydantic factor schemas into `$defs` and point to them by reference. Managed Agents rejects reference keywords such as `$ref` wherever they occur in `input_schema`. This schema breaks the rule:

```json
{
  "type": "object",
  "properties": { "order": { "$ref": "#/$defs/Order" } },
  "$defs": {
    "Order": {
      "type": "object",
      "properties": { "order_id": { "type": "string" } }
    }
  }
}
```

**Fix.** Inline the factored schema before declaring the tool:

```json
{
  "type": "object",
  "properties": {
    "order": {
      "type": "object",
      "properties": { "order_id": { "type": "string" } }
    }
  }
}
```

**Other schema causes to rule out.** A `oneOf`, `anyOf`, or `allOf` at the top level of the schema is rejected as well. Property names must be between 1 and 64 characters long and built from letters, digits, underscores, dots, and hyphens, so a name containing a space fails.

**What can stay.** Keywords that MCP servers commonly emit, including `additionalProperties` and `title`, are accepted and need no stripping.

**If you fix it in the server.** Changing the schema that the server publishes is a change to its tools, and that calls for two follow-ups. First redeclare the tools, on the agent or on an idle session through an agent configuration update. Then restart the worker.